**"That doesn’t look like a claude.ai export"**

"That doesn’t look like a claude.ai export" is a message from the import wizard in Claude Desktop on third-party (3P), the mode that runs on an organization's own inference provider. The response is to choose the `.zip` file of your claude.ai export in the form you downloaded it. An export that came as more than one `.zip` file needs all of its files chosen together.